The Clinical Trial Forecast style guide, in Anthropic's anthropics/life-sciences repository, tells Claude to write for a reader with a pharma development or biostatistics background. Standard terms of the trade should be used and need no explanation. The guide names these: responder difference in percentage points, non-responder imputation, estimand, co-primary, alpha allocation, attenuation, winner's curse, mixture prior, conditional power, Monte Carlo interval, MMRM, retrieved-dropout imputation and tipping-point analysis. The model's own private vocabulary may not appear.